Two edge cases worry a developer writing tests for a crossword-publishing app's Access Transparency checker. In one, nothing has been logged since the last run. In the other, the saved signed snapshot of the log covers zero entries.

The transparency log (beta) defines both. A snapshot is a checkpoint, and the checker sends its tree size as `from` to `GET /v1/compliance/transparency_log/consistency` on the Compliance API.

When `from` equals the latest checkpoint's tree size, the endpoint returns the empty proof. His test should expect that result on a quiet day.

When the held checkpoint has tree size 0, he skips the request. Every log extends the empty log, so there is nothing to prove, and the checker adopts the latest checkpoint directly. Sending `from=0` would return `400`, since `from` must be at least 1.